A landscaping company runs three internal tool servers: quotes, crew schedules and plant inventory. The developer hopes one entry in claude.ai will cover all three.

With a Claude Enterprise MCP tunnel, every MCP server gets its own custom connector, so this company needs three. Each connector URL is assembled from three parts:

- the route name,
- the tunnel domain, which appears on the tunnel's page in claude.ai,
- the server's path.

A route named `docs`, the domain `abc123.tunnel.anthropic.com` and the path `/mcp` combine like this:

```text
https://docs.abc123.tunnel.anthropic.com/mcp
```

The developer builds one such URL per server, using the company's actual tunnel domain, and hands each to an Owner, who adds it under **Organization settings > Connectors**. If this were another install of an existing tunnel, servers that already have a connector would be skipped.